**AI Fluency for Scientists (beta): format and audience**

AI Fluency for Scientists (beta) is a Claude Academy course with 40 lessons that take about 3 hours in total. It offers no completion badge. The course is for working scientists in the life sciences, whether bench, computational or clinical, and no AI experience is needed. Each lesson takes 2 to 7 minutes, and most of the lessons are hands-on exercises in Claude.